A customer of a market-research tool reports a poor final report. The tool runs on Claude Managed Agents, and the customer worked with it over several visits. The trace that the developer opens shows only the last visit.

A trace is the record of one request through a system, and a Managed Agents session doesn't always fit in one. Its OpenTelemetry spans can be spread over several traces, for example when the application sends a later request from a new root trace. With multiagent orchestration on, the session can also have several threads.

The attribute that ties everything together is `anthropic.session.id`. In her observability platform, the developer groups spans by `anthropic.session.id` across traces. The result is the whole session, including all of its threads, however many traces the customer's visits produced.